# Two Dependencies Compared: The Zoom Video SDK and jsoncpp

The Visual Studio configuration that the Zoom plugin (in Anthropic's knowledge-work-plugins repository) gives for the Zoom Video SDK for Windows wires in two dependencies: the SDK itself and the jsoncpp library. Both appear in the same three project settings, with different paths and different failure messages.

**Header paths.** C/C++ → General → Additional Include Directories holds two entries for the SDK, `$(SolutionDir)SDK\h` and `$(SolutionDir)SDK\h\helpers`. jsoncpp needs one, `C:\vcpkg\packages\jsoncpp_x64-windows\include`.

**Library paths.** In Linker → General → Additional Library Directories, the SDK uses `$(SolutionDir)SDK\lib`, whereas jsoncpp uses `C:\vcpkg\packages\jsoncpp_x64-windows\lib`.

**Library files.** Linker → Input → Additional Dependencies lists `sdk.lib` for the SDK and `jsoncpp.lib` for jsoncpp.

**When the SDK is not linked.** The plugin's Build Errors Guide attributes the following message to an unlinked SDK library:

```
error LNK2019: unresolved external symbol "CreateZoomVideoSDKObj"
```

The repair has two parts: add `$(SolutionDir)SDK\lib` to Additional Library Directories, and add `sdk.lib` to Additional Dependencies.

**When jsoncpp is missing.** A different message appears if jsoncpp is not installed or its headers are outside the include path:

```
fatal error C1083: Cannot open include file: 'json/json.h': No such file or directory
```

Here the repair begins with installation. Clone https://github.com/Microsoft/vcpkg.git into `C:\vcpkg`, and from that folder run `.\bootstrap-vcpkg.bat` followed by `.\vcpkg integrate install`. Install the library with `.\vcpkg install jsoncpp:x64-windows`, then add `C:\vcpkg\packages\jsoncpp_x64-windows\include` to Additional Include Directories.